A law student in Lisbon is writing a paper on how one EU rule has changed over time. She needs the wording that applied on a specific day several years ago, and she needs a reference she can put in a footnote. She already works with Claude and wonders whether a plugin exists for this.

VeriActa, a plugin listed in the Claude marketplace, addresses both needs. Its listing describes it as "Official EU and national law for AI assistants: cited provisions as in force on any date." The phrase "as in force on any date" covers her need for past wording, and "cited provisions" covers the reference.

To get it, she opens claude.com/marketplace/plugins/veriacta and selects "Add to Claude", which opens in a new tab.